**On-call handoff: prompt caching in the log-analysis agent**

You are inheriting an agent that runs a tool loop on Claude Opus 4.6 through the Claude API. It uses interleaved thinking, meaning that thinking blocks with Claude's reasoning appear between tool calls. Here is what to know before touching its cache behavior.

**Where the breakpoint sits.** A cache breakpoint marks the content before it for caching. Ours is on the tool result:

```text
User:      Why did the deploy fail?
Assistant: [thinking 1] [tool_use]
User:      [tool_result, cache breakpoint]
```

Do not move it onto `[thinking 1]`, because thinking blocks can't have `cache_control`. The later breakpoint already covers that block, and the history is cached when the request holding the tool results is sent.

**Input tokens that look unexplained.** Thinking read from the cache counts as input, although nobody sees that text again. This is expected.

**Misses on slow investigations.** A task with long thinking can outlast the 5-minute cache. The 1-hour cache duration is the setting that preserves hits across such tasks.

**Misses partway through the messages.** Look for a thinking block that was dropped or cleared. Messages miss starting at that block, while tools and the system prompt stay cached. A drop can follow a model switch or an edit to the history, and the preserved thinking rules define those cases. Since our blocks sit between tool calls, a strip or a drop can invalidate more of the cache.

**Settings changes.** The thinking settings and effort level are part of the prompt. If someone asks to alter the thinking type, `budget_tokens` or top-level effort between requests, plan for the entire cache to be invalidated.